**AND or OR for tool-call deny rules in Inference hooks? And can I allowlist by name?**

Use OR. When your AI security server for Inference hooks (Claude Enterprise only) evaluates a tool call, deny as soon as any single value matches. A rule that requires several matches together, say both a name and a toolset, lets the call pass whenever one value is different or absent.

Allowlisting by name alone is unsafe. A different tool can carry the same `tool_name`, or the same `tool_info.type` (the label for who runs or provides it), so neither is enough to allow a call. The server's address is confirmed only when `tool_info` has an `origin` together with `verified_origin` set to `true`.